To label a quote in Claude's answer with the name of the file it came from, keep the documents in the order you sent them and look up the right one by position, starting from 0 and counting every document in the original request. If that entry is a custom content document, the cited block range likewise lines up with your own content list. The position number that the Claude API's citations feature returns for this lookup is the document index.